A mushroom-foraging app answers questions with `claude-opus-5-6` and lets a second model step in after a refusal. Its developer wants each log line to show everything a request used, yet the token totals she saves only ever match the model whose reply the forager saw.

She is using server-side fallback, which retries a refused request on another model and returns one response. It is in beta on the Claude API and on Claude Models on Google Cloud (Anthropic managed), with the header `server-side-fallback-2026-07-01`. In its responses, the top-level `usage` counts cover just the attempt that produced the returned message, and they never add up tokens from different models.

The complete record is `usage.iterations`, which has an entry for each attempt. Her logger should loop over that array and save every entry's `model`, `input_tokens` and `output_tokens`.